Eight tools for working with Webex from Claude come together in one marketplace plugin. Three have names about listing: `webex-list-meetings`, `webex-list-recordings` and `webex-list-transcripts`. Another three are named for creating, updating and deleting a meeting: `webex-create-meeting`, `webex-update-meeting` and `webex-delete-meeting`. The remaining two, `webex-get-meeting-status` and `webex-get-meeting-summary`, are named for getting a meeting's status and summary. All eight belong to the Webex Meetings plugin in the Claude marketplace.